**Briefing for attorneys reviewing pia-generation output**

The privacy-legal plugin in Anthropic's claude-for-legal repository treats every output as a draft for attorney review. This briefing covers what its pia-generation skill instructs Claude to produce when asked for a Privacy Impact Assessment (PIA).

**Format.** If the plugin's config CLAUDE.md holds the structure of the team's seed PIA, the reference assessment read at first run, Claude is told to follow it. The goal is a document that looks like the team's other PIAs rather than a generic one. The team's own trigger may differ from regulatory triggers for a data protection impact assessment (DPIA), because some teams assess everything and others only high-risk processing.

**A note in place of a PIA.** When no statutory trigger applies and the house trigger isn't met either, Claude is to say that a PIA doesn't appear to be needed. It supplies a one-paragraph note for the file that explains why, in case anyone asks.

**Citation tags.** Each citation is meant to show its origin:

| Tag | Origin |
|---|---|
| `[Westlaw]`, `[regulator site]` or the MCP tool name | A legal research connector |
| `[web search — verify]` | Web search |
| `[model knowledge — verify]` | Recall from training data |
| `[user provided]` | The user |

According to the skill, citations tagged `verify` have a higher risk of fabrication, so they should be checked first. The tags must never be stripped or collapsed.

**Flags on sector-specific law.** Under sectoral regimes such as HIPAA, GLBA, COPPA and FERPA, Claude is told to research any basis or disclosure rules particular to the regime. It must verify that they are current, since statutory definitions and bases are amended often, and it marks uncertain points for the attorney to verify.